**Q: Upgraded the Claude Agent SDK for TypeScript and my build broke on `case 'bypass_permissions_disabled':`. Did session exits change?**

Nothing changed at runtime. Version 0.3.234 removed the unused value `bypass_permissions_disabled` from the `ExitReason` type because it was never emitted. TypeScript code with an explicit `case` branch for that value gets a compile error on upgrade, which is what you hit.

The fix is to delete the branch:

```ts
// remove this line and its body from your switch over ExitReason
case 'bypass_permissions_disabled':
```

Since the value never arrived in practice, that branch never ran, and removing it leaves your application's behavior the same.